`custom_tool_use_id` is the field of a `user.custom_tool_result` event that takes the `id` of the `agent.custom_tool_use` event being answered in Claude Managed Agents (beta). A Python client first runs its own function with `event.input`, then sends the output as a text block in `content`. In this handler, `get_weather` is your function and returns a string:

```python
if event.type == "agent.custom_tool_use":
    result = get_weather(**event.input)
    client.beta.sessions.events.send(
        session.id,
        events=[
            {
                "type": "user.custom_tool_result",
                "custom_tool_use_id": event.id,
                "content": [{"type": "text", "text": result}],
            }
        ],
    )
```